**Q: Our priorities shift during a sprint and I'm tired of restating them in each message. Can Claude Code attach them to whatever I type?**

A UserPromptSubmit hook does this. It fires when you submit a prompt, before Claude processes it, and whatever the script prints to stdout joins Claude's context alongside your prompt. With the configuration below, Claude receives the contents of a sprint context file on every submission:

```json
{
  "hooks": {
    "UserPromptSubmit": [
      {
        "hooks": [
          {
            "type": "command",
            "command": "cat ./current-sprint-context.md"
          }
        ]
      }
    ]
  }
}
```

Beyond injecting sprint context or project priorities, this Claude Code hook can validate prompts before they reach Claude, block certain types of requests based on their content, and add dynamic context such as recent error logs or test results.